Steps 1 through 5 of Sign in with Claude, a beta on Claude Platform, are work that an app's back end repeats for every click on its sign-in button. Step 1 redirects the browser to `auth.claude.com` with a PKCE (Proof Key for Code Exchange) code challenge. Step 2 checks `state` and `iss` when the callback arrives. Step 3 sends the code and the code verifier to `auth.claude.com`, which replies with the ID token. Step 4 validates that token, and Step 5 creates the user's account or links an existing one.